Printing Claude's answer from a successful batch request in Go means walking through the content blocks of the response message and picking out the text ones. The assertion `block.AsAny().(anthropic.TextBlock)` does the picking, and `.Text` gives the string. Those blocks live in `r.Message.Content`, where `r` is the Anthropic Go SDK's Message Batches API type `anthropic.MessageBatchSucceededResult`.

```go
func printText(r anthropic.MessageBatchSucceededResult) {
    for _, block := range r.Message.Content {
        if text, ok := block.AsAny().(anthropic.TextBlock); ok {
            fmt.Println(text.Text)
        }
    }
}
```